Ingrid, an assistant corporate secretary, knows which contracts must be disclosed but not how the attachment should look. According to the material-contract-schedule skill in the corporate-legal plugin of Anthropic's claude-for-legal repository, disclosure schedules are usually a numbered list or a table, sometimes with sub-parts by contract type. The material contracts schedule should match the format of the other schedules in the draft agreement. The skill's template begins:

```markdown
## Schedule 3.[X] — Material Contracts

The following are the Material Contracts as of the date hereof:

### (a) Customer Contracts

1. [Agreement Title], dated [date], between [Target] and [Counterparty].
   [Brief description if the format calls for it.]
   [VDR: path]
```

It continues with `(b) Supplier Contracts` and `(c) Real Property`, and the sub-parts follow the agreement's definition structure. Each entry gives the agreement title, date, parties and a VDR (virtual data room) path.